**REVIEW.md (anthropic-sdk-csharp): synchronous waits on tasks**

Among its repository-specific rules, `REVIEW.md` in anthropics/anthropic-sdk-csharp, the Anthropic SDK for C#, reports as Important the use of any of these three on an unfinished task:

```csharp
.Result
.Wait()
.GetAwaiter().GetResult()
```

The rule has one carve-out, which is code inside a synchronous `Stream` or `Dispose` override. It is worded for unfinished tasks, so the task's state is part of the condition.